# Code review: a pull request that changes Claude Code configuration

This pull request in a monorepo edits `packages/api/CLAUDE.md`, the instruction file that Claude Code loads for the API package. It goes through normal review because CLAUDE.md edits should be handled like other documentation changes, which keeps conventions aligned with the code.

```diff
 Never edit a migration after it has merged. Add a new migration instead.
-Refactor only one file at a time.
```

**Comment 1, on the removed line.** The author says this rule was a workaround for an older model's limitation. Rules of that kind are worth revisiting after major model releases, since they may turn into overhead. The deletion is approved, provided the author has confirmed that the limitation is gone.

**Comment 2, on the planned follow-up.** The description proposes adding a multi-step procedure that only API work needs. A per-directory skill in `packages/api/.claude/skills/` suits that better, because such a skill gives Claude an area-specific procedure that loads only when relevant.

**Comment 3, on an assumption in the description.** It states that people who launch `claude` in `packages/api/` will inherit the root `.claude/settings.json` just as they get the root `CLAUDE.md`. That is incorrect. Project settings don't pass down from parent directories the way CLAUDE.md files do. The launch directory decides which project settings apply, along with which files Claude can read and edit without a further permission grant and which CLAUDE.md files load at startup.

**Comment 4, a suggestion.** To spot missing instructions sooner, consider a `Stop` hook. It is handed the session transcript's path once Claude finishes responding, which lets a script review what happened and propose CLAUDE.md changes right after a gap shows up.